**I keep getting a 404 when I try to delete a group's Claude Code managed settings, and I've triple-checked the URL. What else could be going on?**

Check the beta header first. Each request to `DELETE /v1/organizations/claude_code/managed_settings/rbac_groups/{rbac_group_id}` has to include it:

```
anthropic-beta: ce-claude-code-managed-settings-2026-10-06
```

Leaving it out produces a `404`. So does calling from an organization that has not been enabled for this beta: the Claude Code Managed Settings API is in beta and only Claude Enterprise organizations can use it. A third cause is that the RBAC Group has no Claude Code managed settings, in which case the response body's `error.details.error_code` is `rbac_group_managed_settings_not_found`.